Two ID prefixes need to be kept apart in the beta Connectors API for Claude Enterprise organizations. An `mcpsrv_` ID belongs to a connector that an organization has enabled. An `mcpd_` ID tags the directory listing itself and does not vary between organizations. A Connector Request Block, which stops members from asking for a connector in claude.ai, reports the `mcpd_` kind in `directory_connector.id`.